**Annotated trace: a weather lookup on Claude Opus 4.5**

The trace below follows three Claude API requests to Claude Opus 4.5, a model that keeps previous thinking blocks by default. Thinking is on. Interleaved thinking, which would let Claude reason between tool calls, is not in effect.

**Request 1.** In: the tools configuration and the message "Should I cycle to work in Lisbon tomorrow?" Out: a thinking block, a short text response and a tool use request for the forecast.

> These three output components are the shape of an opening turn that combines thinking and tools. All three are billed as output tokens. Inputs and outputs alike occupy the context window.

**Request 2.** In: every block from request 1, plus a `tool_result` holding the forecast. Out: "Dry and mild, so cycling should be fine."

> No thinking appears here. Without interleaved thinking, Claude answers tool results with text alone. The accounting matches request 1: each input and output component counts toward the window, and the output is billed at the output token rate.

**Request 3.** In: the full history and a new `user` message, "What about Friday?" Out: a new thinking block, then the rest of the reply.

> Reasoning resumes because a `user` turn has arrived from outside the tool use cycle.

> The thinking block from request 1 is still in context. Its tool cycle is finished and it no longer has to stay, but Claude Opus 4.5 retains it. Thinking block clearing is the mechanism for taking it out. Claude Sonnet 4.6 and later Sonnet models, later Opus models and Claude Haiku 5.5 are among the other models that keep such blocks.